**What does Claude's structured outputs feature retain? Is it eligible for zero data retention, and is `strict: true` on tools treated differently?**

Structured outputs have qualified eligibility for zero data retention (ZDR), and restrictions apply to Covered Models. Your prompts aren't stored, and neither are Claude's outputs. The one item that is cached is the JSON schema, which is kept for up to 24 hours since its last use. That window is measured from the most recent use of the schema.

Strict tool use, which you turn on by setting `strict: true` on a tool, falls under the same terms. It runs through the same grammar pipeline as structured outputs, so the qualified ZDR eligibility and the schema caching cover it too.